**Why one eval run is not enough for a cost audit**

Running the same eval twice against an unchanged Claude API agent can yield two scores and two costs. Someone who reruns the Claude Cookbook's cost optimization notebook live may likewise see numbers that differ from the published ones. For an audit of your own agent, the remedy is to launch many trials in parallel and compare configurations by the spread of their pass rates and costs per task, not by one result. The cause of the variation is that Claude model outputs are nondeterministic.